**Which dream errors in Claude Managed Agents point at a problem with what I passed in?**

Three documented `error.type` values concern the inputs. A dream (research preview) takes a memory store plus past sessions and produces a reorganized store, and it can report:

| `error.type` | Cause |
| --- | --- |
| `input_memory_store_too_large` | The input store is over the pipeline's size limit. |
| `input_memory_store_unavailable` | After the dream was created, its input store was archived or deleted. |
| `input_session_unavailable` | After the dream was created, one of its input sessions was deleted. |

The two `unavailable` errors come from changes made after creation, so look for a cleanup process or a manual action that removed the input while the dream was `pending` or `running`.